**Why batching tool results is risky during a workflow run**

One refused event sinks every event sent with it in Claude Managed Agents (beta). Picture three calls from the threads of a workflow run, one of whose threads the server has already archived. If all three results share a request and the late one is refused, the two valid ones are refused as well. Separate requests confine the failure to the result that caused it. With the Python SDK, that means a single result in the `events` list of each `client.beta.sessions.events.send` call:

```python
client.beta.sessions.events.send(
    session_id,
    events=[
        {
            "type": "user.custom_tool_result",
            "custom_tool_use_id": event.id,
            "content": [{"type": "text", "text": result}],
        },
    ],
)
```